Claude Code for Enterprise, according to Anthropic, has enterprise governance backed by SOC 2 Type II, ISO 27001 and ISO 42001 certification, and it is encrypted both in transit and at rest. Sessions run in one of two places. Local Claude Code sessions run on the user's machine and call the model API directly. Cloud sessions run in isolated virtual machines.